**The `multiagent` field and dynamic workflows**

An agent's `multiagent` field in Claude Managed Agents turns on dynamic workflows, a beta feature (`managed-agents-2026-04-01` header) in which the agent writes a program that runs many agents in phases. Set the field as follows:

```json
{
  "multiagent": {
    "type": "multiagent_20261001",
    "workflows": {"type": "enabled"}
  }
}
```

The server runs each workflow in the background as a workflow run. Use the agent's system prompt to tell it when to start a run. To follow a run, watch the `workflow_run.*` events on the session's event stream.